**None of my tools are ready when the session opens, so I marked every one `defer_loading: true`. Now I see a 400. Related?**

It can be. On the Claude API, a request in which all tools are deferred can be rejected with a 400. If the conversation might use tools at any point, include at least one non-deferred tool, meaning one without `defer_loading: true`, starting with the very first request.

Declare it up front because adding it later is harmful on models with preserved thinking, such as Claude Fable 5.2. There, earlier `thinking` blocks are checked against the set of `tools`, and a regular tool should never be appended once the conversation is underway. The tools that aren't ready yet can keep `defer_loading: true` alongside your non-deferred one.